**`Anthropic\Bedrock\MantleClient`**

`Anthropic\Bedrock\MantleClient` connects the Anthropic PHP SDK to Claude on Amazon Bedrock through `bedrock-mantle`. It is created with its constructor, and the AWS region is passed as the named argument `awsRegion`:

```php
use Anthropic\Bedrock\MantleClient;

// $region holds your AWS region
$client = new MantleClient(awsRegion: $region);
```

The `Anthropic\Bedrock` namespace also contains a class named `Client`, which serves `bedrock-runtime` instead and is created with static methods.